The event type `user.custom_tool_result` delivers the output of a custom tool, one that your own code executes, to a Claude Managed Agents session. In the TypeScript SDK (`@anthropic-ai/sdk`) it travels through `client.beta.sessions.events.send`, a method in the beta namespace whose arguments are the session ID and an object with an `events` array. The event itself has a `type`, the ID of the call that it answers, and the output as content blocks.

```typescript
await client.beta.sessions.events.send(session.id, {
  events: [
    {
      type: "user.custom_tool_result",
      custom_tool_use_id: "sevt_abc123",
      content: [{ type: "text", text: "All 42 tests passed." }],
    },
  ],
});
```